Firewall habits led the developer of a stargazing planner to write `*.example.com` and `example.org:443` when limiting where the agent could read. A third entry had a letter with an accent. The agent would not save.

Domain lists for `web_search` and `web_fetch` in Claude Managed Agents take plain ASCII hostnames only. These forms make an entry invalid and produce a 400 `invalid_request_error`:

- a scheme, as in `https://example.com`
- a port, as in `example.com:443`
- a wildcard, as in `*.example.com`
- non-ASCII characters, which must be converted to the name's `xn--` Punycode form

The wildcard is unnecessary anyway, because `example.com` already covers its subdomains. Letter case does not matter, and a single trailing `/` is ignored.

```json
{
  "type": "web_fetch",
  "name": "web_fetch",
  "enabled": true,
  "allowed_domains": ["example.com", "example.org"]
}
```